**Q: What JSON example did SEP-1330 give for MCP elicitation with several choices and display labels?**

The proposal (created 2025-08-11, Final status) shows this, with the top-level `title` and `description` omitted here:

```json
{
  "type": "array",
  "minItems": 1,
  "maxItems": 3,
  "items": {
    "anyOf": [
      { "const": "#FF0000", "title": "Red" },
      { "const": "#00FF00", "title": "Green" },
      { "const": "#0000FF", "title": "Blue" }
    ]
  },
  "default": ["Green"]
}
```

Each `const` is a value and each `title` is its display name. Two details need care before copying it. The example uses `anyOf` where the proposal's TypeScript type `TitledMultiSelectEnumSchema` uses `oneOf`, and its `default` contains the title `"Green"` instead of a `const` value. The current MCP specification is authoritative over this historical record.